**Each request should produce one ticket-routing action. Claude sometimes gives two, sometimes just prose**

I'm calling the Claude API with a handful of routing tools. What guarantees a single action?

**Answer:** Two settings in the `tool_choice` object work together. Choose type `any` or `tool`, the forced tool use types, and set `disable_parallel_tool_use` to `true` beside it. With that pair, Claude calls exactly one tool:

```json
{"type": "any", "disable_parallel_tool_use": true}
```

Check your model first. Models without forced tool use reject `any` and `tool` with a 400 error. Claude Opus 5 (`claude-opus-5`) is one model that supports forced tool use. On a model that lacks it, use type `auto` with the same flag, which allows at most one tool call.